A commercial greenhouse wants planting calendars written by an inexpensive model, with a stronger one weighing in on crop rotation. The developer keeps both model IDs in a settings file under `writer` and `planner` and has to map them onto one request.

With the advisor tool (beta, server-side) on the Claude API, each ID has its own slot. The writer is the executor, which does most of the token generation, and it goes in the request's top-level `model`. The planner is the advisor, and it goes in the `model` field inside the tool entry:

```json
{
  "model": "claude-sonnet-5",
  "tools": [
    {"type": "advisor_20260301", "name": "advisor", "model": "claude-opus-5-6"}
  ]
}
```

Swapping these two IDs would make an invalid pair and return `400 invalid_request_error`, since the advisor must be at least as capable as the executor. Claude Opus 5.6 as advisor also requires data retention; organizations that don't meet that requirement use `claude-opus-5-5`.